A developer on a form-intake product wants to flip on HIPAA readiness for a week in a staging workspace, see what changes and flip it back. A colleague adds that it may already be active, since the company enabled it on its older Anthropic organization.

Neither assumption holds on Claude Platform on AWS, the Anthropic-operated offering reached through AWS. HIPAA readiness covers the whole organization, so it can't be confined to one workspace. It is also permanent: once it is enabled, an administrator can't disable it. And it doesn't carry over from any other Anthropic organization, so the older setting has no effect here.

Before enabling it, the developer should go through Anthropic's feature eligibility table and the list of what HIPAA readiness does not cover. The HIPAA Implementation Guide at trust.anthropic.com/resources describes requirements and covered features.